Devraj consults for two companies, and each has its own organization on Claude Platform. He built a workload identity federation rule in the first company's organization and hopes to save time by pointing it at a workspace owned by the second.

The Claude API does not allow that pairing. Its Add Federation Rule Workspace endpoint, `POST /v1/organizations/federation_rules/{federation_rule_id}/workspaces`, enables a rule for a workspace only within one organization: the rule named by `federation_rule_id` and the workspace named by `workspace_id` must both belong to the caller's organization. To serve the second company, Devraj needs a rule that belongs to that company's organization, a workspace in the same organization, and an OAuth access token with the `org:admin` scope as the caller there. An Admin API key would not be accepted.